An owner of a Claude Team or Enterprise organization may want to choose the plugins that people can see and use, and hand out a curated set to the whole organization. That control reaches chat and Claude Cowork, and also Claude Code when the user signs in there with a Claude account. The way to set it up is to create a plugin marketplace.